The owner of a growing plaintiff firm has individual matters under control but struggles to see who is overloaded, which files deserve attention first, and what income to expect. Eve Legal, an AI platform for plaintiff-side firms that runs on Claude, moved into that territory the month before Anthropic's case study on it. Eve expanded from managing cases to optimizing firms, covering attorney workloads, case prioritization, and revenue projections. Other items were still on the roadmap at that time: deeper agentic workflows, multi-step drafting, and agents that learn from a firm's feedback on everything from writing style to case strategy. Matt Noe, Eve's Co-founder and Chief Product Officer, described the direction as "Personalizing it per case, per lawyer, and per organization."